# Code review: a gateway handler for Claude Tag tokens

This Python handler belongs to a gateway that receives identity tokens through Claude Tag's Federated agent access. The token is a signed JSON Web Token (JWT). Here `verify_with_library` is the team's own wrapper around a JWT library, and it tests only the signature and expiry.

```python
def handle(token):
    claims = verify_with_library(token)
    if claims is None:
        print("rejected", token)
        return 401, "bad token: " + token
    return 200, "ok"
```

**Only two of five checks run.** A maintained JWT or OIDC library is the right base, but verification needs signature, issuer, audience, expiry and subject.

**Issuer and audience are unconfigured.** Most libraries skip both until told otherwise. Set the expected `iss` to exactly `https://identity.anthropic.com/agents`. Set the expected `aud` to the address registered for this gateway, using the library's audience option rather than comparing raw claim text.

**Nothing looks at the subject.** All Claude Tag organizations share one issuer, and libraries don't test `sub` for you. Compare it with a set of your own agents' full subjects, plus the **Control subject** that a gateway's list must include:

```python
if claims["sub"] not in ALLOWED_SUBJECTS:
    return 401, "unauthorized"
```

If an exact list is impractical, the minimum is that `sub` starts with your **Subject prefix** or that `tenant` equals your organization ID. That form admits every agent in your organization.

**The error body echoes the token.** Any failed check should end in a rejection with a generic 401 that doesn't repeat the token.

**The log line leaks the token.** Replace the `print` call so that logs hold the subject and the decision, never the token.